Bouquet suggestions at an online florist come from a chat on Claude Fable 5.1. When storing replies, the code filters out any content piece with blank text, on the theory that blanks carry nothing worth keeping.

That filter should go. Claude Fable 5.1 is a model with preserved thinking, and the Claude API gives each request that returns thinking blocks a prefix check, a comparison of every block with what came before it. Skipping thinking blocks whose text is empty is one cause of failures in that check. The first habit of an append-only integration addresses it: each assistant turn goes back exactly as the API returned it, with empty-text thinking blocks included. For the florist, that means saving the whole assistant turn without filtering and replaying it unchanged. The other two habits are building `system` and `tools` once per conversation and putting updates in new messages at the end.